An infrastructure engineer at an e-commerce company followed an old internal wiki page and placed the Claude Code policy at `C:\ProgramData\ClaudeCode\managed-settings.json` on her Windows images. Nothing was enforced.

Claude Code doesn't read that legacy Windows path. File-based managed policy belongs in the system directory for each operating system:

* **macOS**: `/Library/Application Support/ClaudeCode/`
* **Linux and WSL**: `/etc/claude-code/`
* **Windows**: `C:\Program Files\ClaudeCode\`

That directory holds `managed-settings.json`, an optional `managed-settings.d/` directory for a policy split across several files, and `managed-mcp.json` for managed MCP servers. She should move the file to `C:\Program Files\ClaudeCode\managed-settings.json` and run `/status` inside Claude Code in a terminal. When the file applies, the output lists it:

```text
Setting sources: Enterprise managed settings (file)
```